**Natural-language access to projects, tasks, milestones and timesheets**

Working with projects, tasks, milestones and timesheets in natural language through an AI assistant is the purpose of one connector in the Claude marketplace. Those four record types live in Zoho Projects, and the link to them uses MCP, the Model Context Protocol. The claim that assistants can interact with them this way comes from the marketplace listing for the Zoho Projects MCP connector.